Descriptions usually get longer during trigger optimization, as the author broadens the scope of an Agent Skill or spells out what it does not do. For that reason, an author who has just written the winning text into `SKILL.md` should count its characters before moving on. The `description` has to come in under 1024 characters, the hard limit enforced by the Agent Skills specification. A few sentences to a short paragraph is usually the right size.